$0.625 USD versus $0.05 USD is the difference in one sample retry after a Claude refusal, assuming 100,000 tokens were cached and the second model charges $5 USD per million input tokens. The higher amount is the cost of caching them again with no token. The lower amount applies when the retry includes the token that came back with the refusal. Each model sets a different price for cache reads, so these figures are not a general rate. The Messages API beta responsible for the saving is fallback credit.